Claude Code, Anthropic's agentic coding tool, fits four common development situations. It builds features from a plain-English description, with Claude writing the code, running tests and creating commits. It debugs when an error message is pasted in, analyzing the codebase to identify and fix the problem. It answers questions about how the parts of an unfamiliar codebase work together. It also automates tedious tasks, including fixing lint errors, resolving merge conflicts and writing release notes.